**Building a Loop Versus Repairing One: Two Topics in an Anthropic Webinar**

Anthropic's on-demand webinar "Startup Builds: Getting Started with Loops," presented by Mark Nowicki from the Applied AI team, lists two stopping-related topics for Claude Code loops among its learning goals. One concerns building a loop that finishes, and the other concerns a loop that won't stop.

**Building a loop that finishes.** Here the webinar names three steps. The builder defines what done means for the job, sets a budget, and adds a checkpoint. The session description says these steps are shown while a working loop is built live.

**Fixing a loop that won't stop.** The other topic is repair. The webinar promises to show how to fix a Claude Code loop that keeps running, and it lists this goal together with the take-home material: runnable loop recipes that attendees can rerun on their own codebase.

A third learning goal, choosing which kind of loop to use, is listed ahead of both. The webinar says there are four loop patterns in Claude Code and explains which one to reach for depending on the job in front of the developer, along with how each pattern works and what it is for.